**Claude Code wrote the whole feature, then I opened the pull request myself in the browser. Does the analytics report count that PR?**

Not under the metric's definition. In the Claude Code Analytics API, `pull_requests_by_claude_code` is the number of pull requests created through Claude Code's PR functionality, and a PR that you open by hand wasn't created that way. Its sibling, `commits_by_claude_code`, follows the same rule: it counts git commits created through Claude Code's commit functionality. Both sit under `core_metrics` in each record. For the code itself, look at `lines_of_code.added` and `lines_of_code.removed`, which total the lines that Claude Code added and removed across all files. On a dashboard, label the two counts as commits and PRs created through Claude Code.